Three times now, the maintainer of a film festival's submissions-sorting agent has compared a new option against Anthropic's self-hosting pages. The spelling and nesting match, yet the server, installed some while ago, won't accept it.

For self-hosted Claude Managed Agents, the remedy is to upgrade the server: that is the fix when it rejects a setting that the self-hosted documentation shows.

Handle it as a real upgrade. An upgrade calls for a backup. On Docker Compose, it also replaces `docker-compose.yml`, so added variable names and mount lines must be entered again in the new release's file before its stack starts.

Other rejections have other fixes. A mistyped key, an "Environment only" setting placed in the YAML file, or a setting for a provider that isn't in use also stops the server, and each is corrected in the configuration.